**Q: Set `"sshHostAllowlist": true` to allow everything. Now nobody can open SSH sessions in Claude Desktop. Why?**

`sshHostAllowlist` is a managed setting that expects an array of hostname patterns. On Claude Desktop v2.26454.0 or later, a value that Desktop can't read as a list of hosts, such as `true` or an object, counts as an empty array until you correct it. An empty array turns SSH sessions off, which explains the lockout.

`null` is the one exception. It counts as unset, which allows any host, although SSH sessions are off by default with a third-party provider.

To allow every host explicitly, use the pattern that matches any host:

```json
{
  "sshHostAllowlist": ["*"]
}
```